**I live in the terminal and rarely open a browser for debugging. Does the Inspector V2 plan for MCP cover people like me, and on what schedule?**

It does, with two front-ends. The CLI Inspector is a command-line interface and the TUI Inspector is a terminal UI. Both share Inspector Core, the common code layer that provides MCP and protocol interfaces to all Inspector front-ends. Under the Inspector V2 Working Group charter, the CLI and TUI Inspectors are to be merged to the `v2/main` branch of `modelcontextprotocol/inspector` and working end-to-end with Inspector Core by the end of Q2. That is the same deadline set for Core working end-to-end with the Web UI.